`thinking: {"type": "disabled"}` turns off thinking, Claude's reasoning before an answer, in the Claude Messages API. It works on models that accept that value, and only a few models let you turn thinking off. Lowering effort, the setting that changes how readily and how deeply Claude thinks, is the better first step.